New opening hours, a renamed service, a reworded headline, a translated site, an extra product, service or question, or a Call or WhatsApp button can all be requested in a Claude conversation, and an undo point is saved with each edit. Larger design changes move to an editor, where the request waits for the user's confirmation. That editor and these chat edits are part of WeInc, the Claude marketplace connector for making and publishing websites.